When picking a key for Anthropic's Compliance API, start from the data that the integration reads. For claude.ai chats, files, projects, or transcripts of sessions in apps such as Cowork and Claude Code, both the key type and the scope matter: it takes a Compliance Access Key (`sk-ant-api01-...`) with `read:compliance_user_data`. For activity events from across the organization, only the scope is decisive. Those events come from the Activity Feed, and whichever key has `read:compliance_activities` can query it.